**Q: I've always made eval criteria pass/fail because it's cleaner. For our Claude summarizer the requirement is "shorter is better, but not at the cost of completeness." Where should I set the length cutoff?**

Hold off on the cutoff. That requirement expresses a tradeoff, and for tradeoffs a continuous measure that the eval reports is preferable to a hard pass/fail line. The reason is asymmetry: you can always apply a threshold later to recorded continuous values, but a binary grade throws away the shape of the tradeoff. With only pass or fail stored, you can't see how completeness changes as summaries get shorter. Have the eval report the measure itself on each case, and pick a threshold afterward if you need one.